Two steps were sketched on the whiteboard for a museum's audio-guide backend: first confirm that an incoming notification about the script-writing agent is authentic, then turn its contents into something the Rust code can work with. The developer was about to write a parser for the second step.

That parser is unnecessary. For a Managed Agents webhook (an HTTP delivery from Claude Platform to your server), the Rust SDK's beta `verify` method does both jobs. It checks the delivery's signature and timestamp, and on success its return value is the parsed event.

```rust
let event = client.beta().webhooks().verify(&body, &headers)?;
// `event` is the parsed webhook event
```

Give it the raw request body along with the headers, then continue from `event`. A client created with `Client::from_env()` takes the signing secret from `ANTHROPIC_WEBHOOK_SIGNING_KEY`.